**Atlan's AEO Skills plugin: an overview**

"AEO Skills: AI Visibility Audit and Reports" is a plugin in the Claude marketplace made by Atlan. The marketplace files it under three categories, Marketing, APIs and Websites, and shows it with the Verified developer tier. That tier means the plugin comes from a developer whose identity Anthropic has verified.

The plugin is meant for answer engine optimization (AEO), generative engine optimization (GEO) and AI SEO. According to its marketplace listing, it performs an AEO audit of the user's own website with five AI services in view: ChatGPT, Claude, Perplexity, Gemini and Google AI Overviews. The audit answers three questions. The first is whether those services can reach and read the site's pages. The second is whether they cite the site or name the brand. The third is what the owner should improve for readers.

The listing states one limit plainly: the plugin "reports and advises: it does not write or publish content."

Six skills make up the plugin:

1. `aeo-audit`
2. `ai-citation-tracker`
3. `ai-crawler-check`
4. `ai-visibility-setup`
5. `daily-ai-visibility-report`
6. `weekly-ai-visibility-report`

These correspond to the features that the listing names, which are a page audit, a citation tracker, a robots.txt check for AI crawlers, and daily and weekly AI visibility reports, with one further skill that sets up the tracking.